A cloud administrator at a weather-app company is writing an IAM policy for analysts who will call Claude from scripts using a pasted key. He assumes that holding the key is sufficient, so his draft policy is nearly empty.

On Claude Platform on AWS, an API key does not replace IAM permissions. A principal that uses API key authentication needs everything required of a principal that signs requests with SigV4 (AWS Signature Version 4), and one action more. His policy should grant:

* `aws-external-anthropic:CreateInference` on the workspace
* `sts:GetWebIdentityToken`
* `sts:TagGetWebIdentityToken`
* `aws-external-anthropic:CallWithBearerToken`

The first three are shared by both authentication methods. The fourth is specific to keys, and he grants it to the principals that should be allowed to authenticate with an API key.